**Session reconstruction from Office agents collector spans**

Session reconstruction turns the spans that Office agents send to a custom OpenTelemetry collector into a complete, ordered transcript of the interaction. It works for Claude.ai deployments and for direct provider deployments (Amazon Bedrock, Google Vertex AI, or a gateway). The modes differ in how the user is identified: by `user.email` or `user.account_uuid` on Claude.ai, and by correlating the session with identity provider logs on a direct provider. Assistant response text is not included in the emitted span data.